# Sorting Claude models by max output for a 90K-token document

A publishing tool must produce a 90K-token manual in one synchronous Messages API response. The limit that decides this is max output, the most tokens a model can generate in that response. The context window is a separate number. Claude models fall into three max-output tiers.

**128K output, enough for the manual.** Every model in this tier also has a 1M-token context window.

- Opus: Claude Opus 4.6, 4.7, 4.8, 5, 5.5 and 5.6.
- Sonnet: Claude Sonnet 4.6, 5, 5.5 and 5.6.
- Haiku: Claude Haiku 5.5, priced from $0.10 input and from $0.50 output per MTok (million tokens).
- Fable and Mythos: Claude Fable 5.2 and Claude Mythos 5.2 at $8 input / $40 output per MTok, plus Fable 5.1, Fable 5, Mythos 5.1 and Mythos 5 at $10 / $50. The Mythos models have limited availability and are open only to organizations verified through Anthropic's verification programs.

**64K output, too small.** These have 200K-token windows: Claude Opus 4.5, Claude Haiku 4.5 ($1 / $5), and Claude Sonnet 4.5 and Sonnet 4 ($3 / $15). The two Sonnet models are retired except on certain cloud platforms.

**32K output, far too small.** Claude Opus 4.1 and Claude Opus 4 have 200K windows and cost $15 / $75. They too are retired apart from certain cloud platforms.

On a 64K model the manual would need at least two responses, and on a 32K model at least three.